**`/clear` and the WebSearch count**

`/clear`, run at the Claude Code prompt, starts a new conversation and also resets the count of WebSearch calls that the session search limit tracks. There is one exception. If work that can still spawn subagents survives the clear, such as a running workflow, the count carries over instead of resetting.

```text
/clear
```